For Zoom to treat a URL as a valid OAuth redirect, a General App has to list it. An entry may be complete, like `https://subdomain.domain.tld/path/oauth/callback`, or a base such as `https://subdomain.domain.tld`. The app must also declare its callback endpoint; the Team Chat setup guide in the Zoom plugin (Anthropic's knowledge-work-plugins repository) gives `http://YOUR_DEV_HOST:4000/auth/callback` for local development and `https://yourdomain.com/auth/callback` for production. The list goes in OAuth Allow Lists and the endpoint goes in OAuth Redirect URL, and both are required.